# `ZoomS2SAuth` in Node.js and Python compared

The authentication-flows guide of the partner-built Zoom plugin (rest-api skill, in Anthropic's knowledge-work-plugins GitHub repository) supplies one token manager class in two languages. `ZoomS2SAuth` handles Server-to-Server (S2S) OAuth, the Zoom flow for backends. Both versions are constructed with the account ID, client ID and client secret. Each keeps the access token in a cache, works out its expiry from the `expires_in` field of the token response, and fetches a fresh token automatically once the cached one is within 60 seconds of expiring.

The differences lie in time units, failures and empty replies.

| Concern | Node.js | Python |
|---|---|---|
| Expiry buffer | `this.tokenExpiry - 60000` (milliseconds) | `self.token_expiry - 60` (seconds) |
| Failed token request | Throws an error built from `error` and `reason` | `raise_for_status()` |
| Failed API call | Throws an error with the HTTP status and error body | `raise_for_status()` |
| Empty reply | Returns null on status 204 | Returns None when there is no content |

Node.js composes its own messages. For the token request:

```javascript
throw new Error(`Token error: ${err.error} - ${err.reason}`);
```

For an API call:

```javascript
throw new Error(`Zoom API ${response.status}: ${JSON.stringify(err)}`);
```

Python leaves both cases to the `requests` library.

Empty replies need handling because some Zoom endpoints answer with 204 No Content, which leaves no JSON to parse. The Node.js `request` method tests the status code:

```javascript
if (response.status === 204) return null;
return response.json();
```

The Python `request` method tests the body instead:

```python
response.raise_for_status()
return response.json() if response.content else None
```